# From sign-off to narrative: the sequence in month-end-prep

After its reconciliation checks, the month-end-prep skill in Anthropic's Small Business plugin (GitHub repository anthropics/knowledge-work-plugins) moves through a fixed order of events.

**First, the summary.** Step 6 is the owner sign-off gate, where Claude presents the state of the close:

```
Needs attention (uncategorized or unreconciled):  X of X resolved
Settlement discrepancies:                        X flagged, X resolved
Suspicious duplicates:                           X flagged, X cleared
Missing receipts:                                X outstanding
Payroll cross-check:                             matched / X difference / no payroll connector
```

**Next, the question.** Claude asks, "Ready to write the P&L summary and export the close packet?" Steps 7–8, the narrative and the export, wait for explicit confirmation.

**Then, the narrative.** Step 7 is a plain-English account of the month's profit and loss (P&L), aimed at 150–250 words. It is meant to be something an owner would share with a spouse or accountant, not a CFO memo. Jargon is avoided, and terms such as "MoM" (month over month) are defined. The six parts run in this order:

1. The headline is one sentence with a currency code, never a bare symbol: "March came in at AUD 12,400 net, up 6% from February."
2. Revenue explains what drove the number, naming products, services or customers if the data shows concentration.
3. Gross margin says whether it held, rose or compressed, and gives the main reason.
4. Key expenses gives one sentence to each line that moved more than 10% MoM or is outside the normal range.
5. The bottom line compares net income with the prior month, and Claude asks whether the owner has a target to compare.
6. The watch list names 1–3 things to monitor next month.